Many enterprises want to put AI to work yet often get stuck with an AI chat that runs parallel to the place where work actually happens. monday.com saw this pattern among its customers, claude.com reported in August 2026, and designed its AI agents as teammates in response. Colleagues hand them tasks via triggers and mentions inside the platform, and every monday agent carries a name, an avatar, access permissions, and restrictions.